# What happens at install time: questions from Claude Code plugin authors

**Will users be asked for my `userConfig` options when they install in a session?**
They will if one condition holds. `userConfig` is the manifest key that declares values your plugin needs from the user. Installing through `/plugin` or `/plugin install` opens the configuration dialog when an option marked `required` has neither a `default` value nor a value already set.

**Is there another action that opens the dialog?**
Yes. When a user enables the plugin from the **Installed** tab in `/plugin`, one unset option of any kind is enough to open it.

**What do VS Code users see?**
Once they install from the plugins dialog in the Claude Code VS Code extension, a form requests the options that are unset, marked `required`, and without a `default`.

**What about installs from a terminal or script?**
No prompt appears, because `claude plugin install` never asks for `userConfig` values. Users have two shell routes. They can add one `--config KEY=VALUE` per value to the install command, for example `--config api_url=https://api.example.com` for an option named `api_url`. They can also pipe a JSON object to `claude plugin configure --values-stdin` later. If anything stays unset, the install command prints a `userConfig options not yet set` line.

**Do I need to install my npm packages myself?**
Possibly not. For a plugin installed from a marketplace, Claude Code installs eligible Node.js package dependencies automatically at the point when it caches the plugin. This covers eligible dependencies only, so some plugins still need an install step of their own.